Whose identity Claude uses, and who pays, depends on the kind of Slack direct message. Message `@Claude` alone after connecting your Claude account, and the session runs on your claude.ai account with your personal connectors, charged to your seat. Talk to Claude in a group DM instead, and it works under service accounts of its own while the organization covers the bill. Claude Tag draws this line between one-to-one DMs and group DMs, so the two should not be treated as interchangeable.